Listing Zoom whiteboards or fetching a single one is handled by two APIs, List all whiteboards and Get a whiteboard. A pair of classic OAuth scopes lists exactly those two. The scope worded "Get my whiteboard(s)" is `whiteboard:read`, and the one worded "Get account’s whiteboard(s)" is `whiteboard:read:admin`, according to the oauth skill of the partner-built Zoom plugin in Anthropic's knowledge-work-plugins repository.